**The pin request in a release pipeline**

A pin fixes an organization-owned plugin to a chosen version. A release pipeline sets it through the Claude Enterprise Plugins API so that members stay on that version while new builds are checked:

```
POST /v1/organizations/plugins/{plugin_id}

{"served_version_id": "<the ID of the version you want served>"}
```

Send the request even when that version is already served. If the plugin was pinned some other way, the request sets the pin through this API. Later uploads are stored but not served. Pinning is permanent, so each later build meant for members has to be promoted.